**Four icons and a fallback**

A winery's intranet lists files uploaded to Claude Enterprise chats and shows an icon for the state of each file's Microsoft classification. The developer's lookup raises an exception for any status that it doesn't know.

The Compliance API reports Microsoft Purview sensitivity labels, in beta for Claude Enterprise organizations, in `purview_sensitivity_labels`. Its `type` field says whether Anthropic read the labels and has four documented values: `found`, `unreadable`, `not_applicable` and `not_checked`. Any other value should be treated as `not_checked`, as this Python function does:

```python
KNOWN = {"found", "unreadable", "not_applicable", "not_checked"}

def label_status(file):
    result = file.get("purview_sensitivity_labels")
    if result is None:
        return None  # Anthropic recorded no answer
    return result["type"] if result["type"] in KNOWN else "not_checked"
```

An absent or `null` field is a separate case, which means that Anthropic recorded no answer.